Each weekend, an auction site generates descriptions for a large pile of newly listed items in one bulk job. The organization has a Legacy Zero Data Retention (ZDR) arrangement with Anthropic, and the job's Claude Platform workspace recently moved to Enterprise Frontier Safeguards (EFS). The developer assumes that the move left bulk processing untouched.

The Batch API is affected here. It normally works with Anthropic Human Review off, meaning that Anthropic's reviewers don't review automated safety findings. The exception is an organization with a Legacy ZDR arrangement, and the exception includes workspaces that have moved to EFS, which always have Anthropic Human Review off.

Two routes remain for the auction site. It can generate the descriptions with the Messages API instead, or it can send the batches from a workspace that has Anthropic Human Review on.